A solo financial advisor is weighing a new tool and wants to see a finished client review document before she links any of her firm's software to it. Anthropic's Claude for Financial Advisors plugin, a set of ready-to-run workflows for Claude Cowork, includes an example of that kind. In the GitHub repository anthropics/claude-for-financial-advisors, the file `skills/onboarding/references/miller-demo.md` holds a document titled "Quarterly Review Prep — Jordan & Casey Miller".

The Millers are a fictional sample client. The document shows what the plugin's `/pre-meeting` skill, which builds a client review prep document, produces for a real household once the advisor's systems are connected. By reading it, she can judge the layout and depth of the output, from the executive summary to the portfolio review and planning topics, without using real client data.